**Q: I administer our Anthropic organization and script everything in Python. When did the SDK's Admin API get workspace rate limits, Claude Code settings and external storage?**

Each came in a different release of the Anthropic Python SDK. Workspace rate-limit updates were added to the Admin API in version 1.16.0 (2026-10-20). Claude Code managed settings followed in version 2.11.0 (2026-11-19). External Storage arrived in version 2.13.0 (2026-11-23), and that one was added to the Admin API beta, so treat it as a beta feature. A single script that touches all three areas needs 2.13.0 or later, while a script that only updates workspace rate limits needs 1.16.0.